**Review notes: correcting an onboarding memo for a Claude Team organization**

A draft memo for new staff described how access works in the company's Claude Team account. These are the reviewer's corrections. Each one applies equally to Enterprise plans.

> "Everyone in the account has the same access."

Incorrect. A person's role dictates what they can see and do. The built-in roles are User, Admin, Owner and Primary Owner, and the memo should list them.

> "Any member can invite a teammate."

Users cannot send invitations. Inviting new members, removing members and cancelling invitations are open to Admins, Owners and the Primary Owner.

> "Ask an Admin if you want your role upgraded."

Direct these requests to an Owner or the Primary Owner, the only roles able to modify roles. They are also the only ones who can invite or remove Admins and Owners.

> "Admins look after single sign-on and feedback settings."

Neither task is available to Admins. Managing SSO and authentication and managing feedback settings both require the Owner or Primary Owner role.

> "The name in Settings > Account is always the Primary Owner."

"Always" is too strong. Settings > Account is usually the place to check, but an organization that has set an internal help contact sees that contact displayed instead. Staff can ask the contact who the Primary Owner is. The memo should add that naming a help contact does not move the Primary Owner role to that person.